**"Hold all findings for the final response" and Claude Sonnet 5.5**

An instruction like "hold all findings for the final response" keeps updates back, so it should be removed when users need to follow Claude Sonnet 5.5's progress. With it gone, the system prompt can state when updates are wanted. One pattern asks for a line describing what the model is about to do before its first tool call, plus a short recap when it finishes. Claude Sonnet 5.5 follows requests of this kind. Human-in-the-loop work, where a person oversees the task, gains the most from them.